To save time, Tomás planned to set up one machine completely, start it, confirm that it worked, and snapshot it as the template for every VM that runs his team's Claude Code sessions. That snapshot would capture two things that must stay out.

For a Claude Code self-hosted runner that runs as a systemd unit on a Linux VM and uses the self-hosted Agent Proxy (public beta), setup is split between the VM image and first boot. At each VM's first boot, Tomás does three things in order: he adds the hosts entry for the proxy, places the secret that the runner starts with, and then starts the unit.

The secret and `/var/lib/claude-runner-started` must be kept out of the image. The example runner unit creates that directory with `mkdir` before the runner starts, and a start fails at that line if the directory already exists.